A construction litigator has two examinations next week: the opposing side's project manager, and an outside inspector with no stake in the outcome. He asks whether the same questioning style suits both. The deposition-prep skill in Anthropic's claude-for-legal litigation-legal plugin treats them differently. An adverse or hostile witness, like the project manager, calls for cross-examination style: closed, leading questions that take one fact at a time. The skill's phrase for this is "Build the box." A neutral third-party witness, like the inspector, gets a mix, often open questions to get the story and closed questions to pin down specifics. Claude is told to identify the witness's posture before drafting anything, because the skill holds that question form depends on it.